Midway through a migration, Chloé deletes the pods that run her company's Claude Code sessions, and fresh ones appear moments later. She also has a few VMs doing the same work, and some one-off Jobs.

She is stopping existing Claude Code self-hosted runners before applying the egress rule for the self-hosted Agent Proxy (public beta), which limits what runners can reach. Kubernetes replaces a Deployment's deleted pods, so she should scale the Deployment of runners to 0 replicas instead.

On each runner's VM, she runs this with her unit's name:

```bash
sudo systemctl disable --now <runner-unit>
```

Runners that her `spawn-runner` hook started, such as the Jobs, need to be stopped too. Before any of this, the orchestrator should already be stopped so it starts no more runners. Stopping runners interrupts their sessions.